**Someone told me the Java server behind Claude Code's jdtls-lsp plugin is the same one the VSCode Java extension uses. True? And where does the project live?**

It is true, according to the README of the jdtls-lsp plugin in Anthropic's claude-plugins-official repository. The plugin uses Eclipse JDT.LS as its Java language server, and the README notes that the VSCode Java Extension also uses JDT.LS. Eclipse JDT.LS is hosted on GitHub at eclipse-jdtls/eclipse.jdt.ls (https://github.com/eclipse-jdtls/eclipse.jdt.ls). The VSCode Java Extension has its own repository at redhat-developer/vscode-java (https://github.com/redhat-developer/vscode-java). The README links to both as places to find more information.